**I ran `claude --permission-mode auto --debug-file classifier-debug.log`, had Claude run `curl https://example.com`, and the log has no `classifier_request_started` line at all. Did I mess up the test?**

It depends on what `/status` says. At the Claude Code prompt, run it and read `Auto mode server`.

`Enabled` means the server is set to review this session's calls. In that state Claude Code sends its own classifier requests only for calls outside the server's review.

`Disabled` means the test hasn't exercised the model in `CLAUDE_CODE_AUTO_MODE_MODEL` yet. Confirm that the permission mode is auto and that none of your permission rules match `curl`, then repeat the check with the sandbox turned off.